**Can an outcome be defined with only a description?**

No. A goal stated through the `user.define_outcome` event of Claude Managed Agents (beta) must come with criteria as well as a description. A developer chooses how to deliver them. Writing them straight into the event means `{type: "text", content}`, and referring to a file means `{type: "file", file_id}`. An inline version looks like this:

```json
{
  "type": "user.define_outcome",
  "description": "Write release notes for version 2",
  "rubric": { "type": "text", "content": "Lists each breaking change." }
}
```

The mandatory field that holds either form is `rubric`.